Who should resend the request, the hook or the library? A developer of a PHP recycling-calendar bot has code wrapped around each Claude call, and it sometimes decides an attempt is worth repeating.

The Anthropic PHP SDK allows both from a middleware, which is code that runs around every HTTP request. In the first approach, the middleware repeats the work itself by calling `$next`, the closure that sends the request, more than once:

```php
$retryOnce = function ($request, $next) {
    $response = $next($request);

    // needsAnotherTry() is the app's own check
    return needsAnotherTry($response) ? $next($request) : $response;
};

$client = new Client(requestOptions: ['middleware' => [$retryOnce]]);
```

In the second approach, the middleware throws `Anthropic\Core\Exceptions\RetryableException`, and the SDK retries the attempt. Once no retries remain, the SDK throws that same `RetryableException` unchanged, so the bot's calling code should be ready to catch it.